A Do Not Call registry, mandatory breach notification and enforcement by the PDPC are the features by which the compliance-check skill in Anthropic's legal plugin identifies Singapore's privacy law, the PDPA. A consent-based framework at the federal level, overseen by the OPC and described as being modernized, is the skill's summary of Canada's PIPEDA. Both laws are among those it lists for monitoring beyond GDPR and CCPA/CPRA, with the instruction to verify current requirements with authoritative sources.